**Let members add their own connectors (Claude for Government)**

**Let members add their own connectors** is a setting in the Integrations category of the Claude for Government **Config** page, and it applies to Claude Desktop. When on, it lets members add connectors of their own as local MCP (Model Context Protocol) servers, under **Settings**, then **Developer**. It is off by default. While the switch is off, Claude Desktop ignores connectors that members already added under **Developer**.